Claude Opus 5.5 became the default model for Doctolib's remote coding agents after the healthcare company ran A/B tests across a set of real tasks. In those tests, as reported in Anthropic's case study, Opus 5.5 produced clearly better results than Sonnet 5.0, the agents' previous default, at 2.5 times lower cost per pull request. Doctolib also came to favor Opus 5.5 for high-impact tasks.